**Printing an environment variable shows no real key**

A script that prints its API key variable inside a Claude Managed Agents (beta) cloud sandbox gets back a stand-in, yet its HTTPS calls to an approved host still authenticate. Managed Agents replaces the stand-in with the true secret as the request leaves, provided the destination is one of the hosts allowed for that credential. Nothing is stripped from what comes back, which means a reply containing the secret (from a header-echoing endpoint, for instance) reveals it. This is how an environment variable credential stored in a vault works.